**What happens to my effort message when the fallback model can't use it?**

*My conversations include a per-message effort message. I figured I should always strip it before retrying on an older Claude model.*

Not always. Claude Opus 4.8 and Claude Sonnet 5 both lack per-message effort, but the right move depends on the fallback credit token. With no token, leave the message out for either model.

With a token, the two models differ. For Claude Opus 4.8, send the message along. Should that retry return a 400 error for the message, drop both the message and the token. For Claude Sonnet 5, omit the message and the token from the outset.